Review write tools, Review tool restrictions, and the Tools tab are the three places where a Team or Enterprise admin can set the 11 limited Microsoft 365 connector tools (email sending, calendar, automatic reply, Teams messaging) to Always allow after seeing a notice about them. The limit ends right away for each tool set this way, and users can then choose Always allow. If a user chose it in the past, that choice can take effect immediately and Claude can stop asking that person. Claude asks everyone else by default until they choose it. HIPAA-enabled organizations get no notice, and the setting doesn't end their limit.